**How many tokens does tool search realistically save? I need a number for a design review.**

The typical figure for the Claude API's tool search tool is a reduction of over 85 percent in the context taken up by tool definitions. For a baseline, consider a common multiserver setup with GitHub, Slack, Sentry, Grafana, and Splunk. Its definitions can consume about 55k tokens before Claude has done any work, a problem known as context bloat. With tool search, the context receives only the 3–5 tools that a given request calls for, and the rest stay out until a search discovers them. Present both numbers as typical values rather than guarantees. Tool search requires a Claude 4.5 or later model.